`aws-external-anthropic:RegisterKey` authorizes `POST /v1/organizations/external_keys` on Claude Platform on AWS. Together with `GetKey`, `ListKeys`, `UpdateKey`, and `DisableKey`, it controls customer-managed encryption key (CMEK) registrations. A registration is an entry in the organization's record of which AWS KMS key ARNs have been registered. The key that lives in AWS KMS is out of reach for this whole group: none of the five actions creates it, modifies it, or disables it.